**Q: Newer model, higher bill, right? I assume Claude Fable 5.2 charges more per token than Claude Fable 5.1.**

It's the other way around: Claude Fable 5.2 has lower per-token prices than Claude Fable 5.1 for both input and output.

| Model | Input, per million tokens | Output, per million tokens |
|---|---|---|
| Claude Fable 5.1 | $10 USD | $50 USD |
| Claude Fable 5.2 | $8 USD | $40 USD |

As a worked example, a job that sends one million input tokens and receives one million output tokens costs $60 USD on Claude Fable 5.1. The same token counts cost $48 USD on Claude Fable 5.2, which is 20 percent less.